Priya maintains a small Claude Code plugin that strangers install from a marketplace. She never hears whether her changelog command helps anyone, and she wants an easy way for users to tell her.

The `marketplace-considerations.md` reference of the command-development skill, part of the plugin-dev plugin in the anthropics/claude-plugins-official repository, suggests ending a distributed slash command with a feedback prompt. After the command's results, the template asks "How was your experience?", explains that "This helps improve the command for everyone", and offers four ratings:

```markdown
Rate this command:
- 👍 Helpful
- 👎 Not helpful
- 🐛 Found a bug
- 💡 Have a suggestion

Reply with an emoji or:
- /command feedback
```

A user can answer with one emoji or use the feedback subcommand. In the template, `/command` is a placeholder, so Priya would put her own command's name there.